**Letting Claude act in each staff member's name**

For Claude to book a meeting room in a particular staff member's name through an MCP server that uses OAuth (per-person sign-in), that person has to sign in on the company's usual sign-in page. The page opens when they locate the server in their own list of connectors in the Claude app and click **Connect**. Every member does this individually. Before the members connect, the company adds the server by entering its URL in the Claude app's organization settings, under Connectors.